**Q: I'm new, and confused: I ask Claude Sonnet 5.6 an arithmetic question, add "number only" on the last line, and worry about getting a wrong total. Does position matter?**

For this model it does. When a question asks Claude Sonnet 5.6 for only a number, the model might miscalculate unless your instruction comes before the question in the user message. Swap the two parts:

```json
{
  "role": "user",
  "content": [
    { "type": "text", "text": "Answer with only a number." },
    { "type": "text", "text": "What is 17 boxes times 24 units per box?" }
  ]
}
```

Both parts belong in the user message of your Claude API request, with the instruction first and the question second.